**What's the exact syntax for a refused navigation and a dismissed dialog in `state_changes`? I need both Python and TypeScript.**

Python uses two classes from `anthropic.tools.browser`:

```python
anthropic.tools.browser.BetaNavigationRefused()
anthropic.tools.browser.BetaDialogDismissed(kind=..., message=...)
```

TypeScript uses plain objects:

```typescript
{ type: "navigation_refused" }
{ type: "dialog_dismissed", kind, message }
```

The refused navigation takes no arguments, while the dismissed dialog carries a `kind` and a `message`. These entries belong in the `state_changes` of the report that your browser driver returns from `_browser_state` (`browserState` in TypeScript). Add one for each navigation your request hook blocked and one for each native dialog your driver dismissed. The browser toolset class for Claude's browser use tool is in beta in both SDKs.